**How Common Room's account-research skill fetches properties**

In Step 3 of the Common Room plugin's `account-research` skill, Claude gathers account data with two tools in order. It calls `commonroom_get_catalog` to learn which Organization properties this particular workspace has. It then calls `commonroom_list_objects`, passing only the `properties` that the user's question needs. For a question about who owns an account, for example, that means `profiles` and the owner `cf_*` custom field.